**I'm a business analyst, and I heard the Claude Skills Cookbook leans toward finance. Is it aimed at someone like me?**

Yes on both counts. The project notes in `skills/CLAUDE.md`, the guide for the Skills Cookbook in anthropics/claude-cookbooks, give its focus domain as Finance & Analytics with practical business applications. The stated target audience is intermediate developers and business analysts.

The cookbook itself is a set of Jupyter notebooks that demonstrate Claude's Skills feature for document generation, covering Excel, PowerPoint and PDF, and its `sample_data/` directory holds financial datasets for the examples.